A nightly job for a fishing conditions newsletter reads its model name from a config file that several people edit. To avoid a failed run, the developer sends a throwaway request first, just to see whether online lookup is accepted.

The Models API makes that probe unnecessary. It reports, for a given model, whether the model accepts the web search tool, the Claude API tool that gives Claude access to real-time web content. The value to read is:

```
capabilities.server_tools.web_search.supported
```

The job can look up the configured model, for example `claude-opus-5-6`, and read this value before sending anything to the Messages API. When it shows that web search is supported, the job adds the `web_search` tool to `tools` and continues. Otherwise it can stop and alert whoever changed the config.